**Design note: a "view source" link for cited answers**

Our returns assistant uses citations in the Claude API, which pair parts of Claude's answer with a quote from a document and that quote's position. We want a small link next to each cited phrase so customers can check it.

**What the link opens.** A citation for a document doesn't include a web address, which leaves the destination to us. Our link will open the cited document at the quoted passage, using the start and end numbers in the citation.

**Two ways of measuring position.** The numbers differ by document format, and the viewer has to handle both.

| Format | Fields | Counting starts at | End value |
|---|---|---|---|
| Plain text | `start_char_index`, `end_char_index` | 0 | First character after the quote |
| PDF | `start_page_number`, `end_page_number` | 1 | One past the quote's last page |

The formats share one rule: the end number sits just beyond the quote. With a `start_char_index` of 47 and an `end_char_index` of 95, the highlight runs from character 47 to character 94. With a quote that lies only on page 3, `end_page_number` is 4, so the viewer should display "page 3" and not "pages 3–4". The formats differ in where counting begins, so a helper that treats both as starting from 0 would place PDF quotes on the wrong page.

**Inputs we may add.** Citations also work for files uploaded with the Files API and in search result blocks, which carry the results of a search the app runs. Either could supply material to the assistant later.